A status page for a travel agency's operations team should show which signing key is in use for each key type. The developer's first draft just displays the first item in the list of keys.

That list is `log_keys`, returned by `GET /v1/compliance/transparency_log/keys` for the Access Transparency transparency log (beta, Claude Platform Compliance API). Its order is defined. ECDSA keys come first, followed by keys of other algorithms. Inside each algorithm's group, the first entry is the key that signs new checkpoints, the log's signed statements of size and root hash. The remaining keys follow, newest first.

Showing only the first array item therefore covers ECDSA alone. The developer groups entries by `algorithm`, keeps the returned order, and takes the first of each group. The array is never empty, so a successful response always contains at least one key.